**`disable-model-invocation: true` in a Claude Code plugin skill**

The setting `disable-model-invocation: true` keeps Claude from invoking a skill on its own, while the skill still runs when someone types its `/<plugin>:<skill>` command. The template skill in Claude Code's "Create your first plugin" guide includes this line:

```yaml
disable-model-invocation: true
```

A skill built from that template carries the setting along unless the author takes it out. Remove the line from any skill that Claude should invoke by itself.